In November 2024, a QA engineer at a desktop software shop was planning two experiments: having Claude click through an installer the way a tester would, and having a second model sort incoming bug reports, some of which included screenshots.

For the first, the Claude API had what she needed. On October 22, 2024, an upgraded Claude Sonnet 3.5 became available, and Anthropic added Anthropic-defined computer use tools for use with that new model.

The second experiment had a limit. Claude Haiku 3.5 arrived on the Claude API on November 4, 2024, as a text-only model, so at launch it could sort the written part of a report but not examine the screenshots. Vision support, which let Claude Haiku 3.5 analyze images, was added on February 24, 2025.